**How much of an old eval should I keep when evaluating my Claude app again?**

The answer depends on trust, which has two sources: an audit of the eval's cases, runner and grader, and the judgment of the person who owns the eval. There are three outcomes.

If the audit and the owner both trust it, use it as your starting point and reuse its grading. If it is trusted only partly, as in "the inputs are fine but the grading is vibes," keep the inputs and rebuild the grading. If it isn't trusted, treat it as one source of inputs among several, alongside production logs, bug reports, hand-written examples and synthesized cases. Even when the old set passes, still ask where realistic inputs could come from.